A branch manager skims a dozen household reviews each week and wants a single place in each that gathers the items needing attention.

The drift-analysis template in the portfolio-rebalance-review skill of Claude for Financial Advisors, an Anthropic plugin for Claude Cowork, ends with a section called "Flags". It has six items, in this order:

1. Band breaches
2. Cash drag
3. Concentrated positions
4. Style drift within an asset class
5. Reference on file
6. Open data-quality items

The "reference" is whatever the portfolio is measured against, such as an IPS (investment policy statement) or an assigned model. Most items have a set wording for an empty result: band breaches, cash drag and concentrated positions read "none", while style drift and open data-quality items read "none identified". Style drift, when present, states what drifted and where.